Every ten minutes, a cron job at a veterinary scheduling company scans cloud audit logs for signs that someone has switched off the encryption key its Claude workspaces depend on. The team would rather be told directly.

Organization webhooks, in beta on the Claude API (beta header `webhooks-2026-10-07`), can replace the scan. The Admin API calls a customer-managed encryption key (CMEK) an external key, which gives two event types their prefix:

- `external_key.failed`: the company's key management service (KMS) keeps refusing Anthropic's use of a key, for example because the key was disabled or Anthropic's access was removed.
- `external_key.recovered`: after the failure event went out, the key works again when Anthropic uses it.

The team registers an endpoint under `/v1/organizations/webhooks` and lists both types in `enabled_events`. Either event can be missed, so the team also alerts on the Messages API's `cmek_key` errors.